**I assumed `sandbox.filesystem.allowManagedReadPathsOnly` would tighten read restrictions. Should I add it to our Claude Code policy alongside Claude Desktop on 3P's read block?**

Leave it out if you rely on that block. When your Claude Code managed settings have `parentSettingsBehavior` set to `"merge"`, which layers the policy from Claude Desktop on third-party (3P) under your Claude Code policy, this key weakens `blockReadsOutsideWorkingDirectories`. It limits the block to Claude's file tools. A shell command that Claude Code recognizes as reading outside the working directories then needs approval, where the block would otherwise make it fail. A second Claude Code policy key, `allowManagedPermissionRulesOnly`, also weakens the block under `"merge"` and should be omitted for the same reason.